Tomás builds a travel-booking assistant in which Claude calls tools several times before it answers. He was about to write a wrapper so that all the requests and tool calls for one answer appear together in his traces.

With OpenTelemetry set up in the Anthropic SDK, the Messages tool runner, the SDK loop that sends requests and runs tools, already does that grouping. The SDK emits an `anthropic.messages.tool_runner` span of kind `INTERNAL`. Its children are the `anthropic.messages.create` span for each request in the loop and the tool span for each tool use that the runner runs.

The parent is whichever span is current in the application when the loop starts, or none if no span is current. To nest the loop under his web request, Tomás starts the runner while that request's span is current.